# Troubleshooting: Claude's Reminders Have Wrong Dates or Never Get Created

These entries apply to a reminder assistant like the project in the Claude Academy course "Claude with Google Cloud's Vertex AI". The fixes are custom tools, which are capabilities that a developer builds and gives to Claude. The course presents both limitations as traits of Claude in general, with no specific model version attached.

## Symptom: a date far in the future is calculated incorrectly

**Cause.** Claude is doing the date math itself. Time-based addition is not something it always handles well, and calculations that reach many days ahead are especially affected.

**Fix.** Provide the "add duration to date time" tool, which adds time periods to dates. The course illustrates the need with the question "what date is 379 days from January 13th, 1973." Rather than trusting Claude's own arithmetic for such a question, the project hands the calculation to a reliable tool that does it accurately.

## Symptom: the date is correct, but no reminder exists

**Cause.** Claude does not know how to set a reminder. Working out the right date and creating a reminder are separate jobs, and Claude has no built-in mechanism for the second one.

**Fix.** Provide the "set a reminder" tool. It fills that gap by giving Claude a way to set up future notifications.

## Telling the two problems apart

Check the date first. A wrong date many days out points to the missing "add duration to date time" tool. A right date with no notification points to the missing "set a reminder" tool. Each tool covers a different limitation, so adding one does not fix the symptom that belongs to the other.